An engineer on a podcast transcription product labels Azure keys with `team=audio`. After preparing one key for use with Claude, she finds that label gone.

She had added the organization tag that customer-managed encryption keys (CMEK) require on Claude Platform and Claude Enterprise, using `az keyvault key set-attributes`. With `--tags`, that command replaces the tags on the current key version and does not add to them. Any tag worth keeping has to be listed in the same `--tags` argument as `name=value`. She reruns it with both:

```bash
az keyvault key set-attributes \
  --vault-name <your-vault-name> \
  --name <your-key-name> \
  --ops wrapKey unwrapKey \
  --tags anthropic-org-<ORGANIZATION_UUID>=true team=audio
```

`<ORGANIZATION_UUID>` is her Anthropic organization ID in lowercase. Restoring `team=audio` alone would have removed the organization tag in turn, and verification of the Azure Key Vault key fails without it.